**Which Claude Code hooks still run after a hooks lock?**

*Adding `"hooks"` to `strictPluginOnlyCustomization`. What stops, what doesn't?*

The managed setting looks like this in `managed-settings.json`:

```json
{
  "strictPluginOnlyCustomization": ["hooks"]
}
```

Two groups stop running in Claude Code. The first is hooks defined in user, project and local `settings.json` files. The second is frontmatter hooks, those declared in the frontmatter of personal and project skills, custom commands and agents, including the ones under `--add-dir` directories.

Hooks in managed settings keep running, and so do hooks from plugins. The exception is skills-directory plugins, the plugin folders users keep under `~/.claude/skills/` or `.claude/skills/`, which Claude Code stops loading once any surface is locked.